**Run-to-run noise on 57 held-out tasks**

Run-to-run noise is the variation in score when an unchanged configuration is evaluated repeatedly, and small evaluation sets have a lot of it. Anthropic's second tau2-bench retail search with the Claude API skill's `hillclimb` command (September 6, 2026) ran Claude Sonnet 5 at default effort three times on 57 held-out tasks and got between 42 and 47 passes. Later in that search, a prompt edit aimed at accuracy scored 79.8% on two runs, dropped to 73.7% on three fresh runs, and was reverted.